Nansen's plugin for Claude includes token lookup among the capabilities on its marketplace listing. For any token, it can return the price, market cap, supply, holders, volume and liquidity. Alongside those figures, the lookup can include two kinds of quantitative scores from Nansen itself: momentum scores and risk scores.